**Three guards behind `read_only` memory**

`read_only`, set as `access: "read_only"` on a memory store attached to a Claude Managed Agents (beta) session, has three effects in a self-hosted sandbox:

1. The `write` and `edit` tools refuse changes under the store's directory.
2. The worker uploads nothing from that directory.
3. The memory-store endpoints reject writes made with the session's `secret`, the per-session credential on the work item.

One gap remains on local disk. `bash` is able to alter the files, although those edits never sync and are overwritten by the next remote change.